**Did Cove know from day one that Claude was the model it wanted?**

No. Cove, the company behind a visual AI workspace, evaluated various large language models (LLMs) before selecting Claude. The team was not even sure at the start that this kind of model would be adequate. Co-founder Stephen Chau put it this way: "We were initially uncertain if LLMs could support our ambitious product vision." According to the Cove customer case study on claude.com, Claude consistently outperformed alternatives throughout Cove's testing. Cove went on to build on Claude 3.5 Sonnet and Claude 3 Haiku.